**Q: I assume `/stakeholder-update` is useless until I connect a project tracker or chat tool. True?**

That assumption is mistaken. The stakeholder-update skill in Anthropic's Product Management plugin has a fallback for the case where no tools are connected: Claude is told to ask you for the context directly. It asks for four things, namely what was accomplished since the last update, the current blockers or risks, the key decisions made or still needed, and what is coming next. Connected tools such as a project tracker, chat, meeting transcription or a knowledge base let Claude pull context itself, but with none of them in place, your answers to those four questions serve as the material for the update.